**Q: Diagnostics as a tool: what stays broken?**

The plan for the support-desk as-tool run in anthropics/single-agent-loop-kit names three things that calling the `diagnostics` subagent as a tool does not fix. First, the subagent still has its own prompt, its own owner and its own evals. Second, each call still hands back a summary, and summaries lose detail. Third, each call is a nested model loop, which adds latency, and it still reads the whole 900-line device log. The plan marks these as points to revisit later and gives the next model upgrade as one example of when to do so. The change itself was kept on 2026-10-09.